The Formatting group of the Final Quality Checklist, the pre-delivery list in the pitch-deck skill of Anthropic's anthropics/financial-services repository, reviews how a populated investment banking deck looks. Text must have sufficient contrast against all backgrounds. Tables must be actual table objects, not pipe- or tab-separated text. Charts and tables must fill their designated areas and not appear as thumbnails. Bullet formatting must be consistent within each section, font sizes must match across same-level boxes, and no content may extend beyond slide boundaries.